An architect has been discussing a floor plan with a design assistant on Claude Fable 5.1, then decides to link the studio's materials database, which is exposed as an MCP server. The developer's first idea is to restart the chat so that the server's tools can be declared from the top.

No restart is needed. A server connected late through the MCP connector joins the running conversation when you define its `mcp_toolset` in a `tool_addition` block, appended in a system message. Nothing sent earlier changes, which matters on models with preserved thinking, where editing `tools` can invalidate Claude's earlier reasoning and lead to a 400 error.

The request carries two beta headers. `inline-tools-2026-09-15` is always one of them, and the other is either `mcp-client-2026-09-15` or `mcp-client-2026-11-21`. Confirm that your platform supports adding an MCP server mid-conversation, and keep the appended message on every later request.